**Worked example: triggers for a code review agent**

The triggering guide in the agent-development skill of Anthropic's plugin-dev plugin for Claude Code has a template library, and one entry is a code review agent that checks adherence to project guidelines and best practices.

The starting point is the guide's general pattern for the `description:` field:

```
description: Use this agent when [conditions]. Typical triggers include [scenario 1 phrased as a prose noun phrase], [scenario 2], and [scenario 3]. See "When to invoke" in the agent body for worked scenarios.
```

Filled in for code review, it becomes:

```yaml
description: Use this agent when you need to review code for adherence to project guidelines and best practices. Typical triggers include the user asking for a review of a feature they just implemented, proactive review of newly-written code before declaring a task done, and a pre-PR sanity check. See "When to invoke" in the agent body.
```

This frontmatter line is loaded whenever the agent is registered, and the harness reads it to decide when to dispatch. The body text below is loaded only once the agent is actually invoked:

```markdown
## When to invoke

- **User-requested review after a feature lands.** The user has implemented a feature and asks whether the result looks good. Review the recent diff and report findings.
- **Proactive review of newly-written code.** The assistant has just authored new code in response to a user request. Run a self-review before declaring the task done.
- **Pre-PR sanity check.** The user signals readiness to open a pull request. Review the full diff first.
```

The three responses differ: a review of the recent diff, a self-review, and a review of the full diff.

A user can signal the third situation in many ways, for example "ready to open a PR", "I think we're done here" or "let's ship this". The guide says not to write a near-duplicate bullet for each phrase. An author keeps one prose scenario and names the variation inside it, noting that the user may signal the intent in any phrasing.